**Q: I've built plenty of generation loops, and each call normally starts cold. In the Claude Cookbook notebook for synthetic test cases, how does a later call know what was already generated?**

Earlier test cases are handed back as examples. In the recipe "Generate synthetic test data for your prompt template," the Python parsing code builds `extracted_variables`, a dictionary mapping each template variable name to its generated value. It adds that dictionary to a running list, which the next call receives:

```python
USER_EXAMPLES.append(extracted_variables)

result = get_test_data(prompt_template, USER_EXAMPLES, planning_text)
```

`get_test_data` is the notebook's own helper function, and it takes the prompt template, the example list, and the planning text Claude should follow. Each parse adds one more test case to `USER_EXAMPLES`. To start over, for instance after editing the plan, the notebook resets the list with `USER_EXAMPLES = []` before calling the helper again.